**Five mistaken assumptions about thinking on the Claude API**

Thinking lets Claude reason through a problem before it replies. These beliefs about it lead to bugs.

**"Turning thinking on leaves the rest of my request unaffected."** Requests that use thinking come under limits that apply with thinking, so review the whole request when adding it.

**"A `thinking` value means the same thing everywhere."** The `thinking` request field configures the feature, but each Claude model handles each value in its own way. On some models thinking is off until the field is set. A model with only extended thinking, which is deprecated, returns `adaptive thinking is not supported on this model`. Adaptive thinking itself takes no `budget_tokens`; remove it and set effort. The Models API lists accepted values in `capabilities.thinking.types`.

**"Reasoning that I can't read takes up no room."** Thinking counts against the context window. Output tokens also count the full thinking even though the response shows a summary or nothing, and `usage.output_tokens_details.thinking_tokens` reports that share.

**"All models retain the same earlier reasoning."** Which thinking blocks from previous turns are kept is decided model by model. The application's duty does not vary in the same way: it returns each assistant turn exactly as received.

**"Prompt caching and thinking are independent."** They interact, and some things invalidate the prompt cache when thinking is used. Placing `cache_control` directly on a thinking block fails with this 400 `invalid_request_error`:

```text
messages.{i}.content.{j}.thinking.cache_control: Extra inputs are not permitted
```

Moving the breakpoint to a later block resolves it, and that breakpoint caches the earlier thinking as well.